Setup token cleanup for a Claude Enterprise MCP tunnel is a three-step routine, repeated for every token. An Owner revokes the token if it isn't revoked yet. You print the certificate authority (CA) fingerprint of each install of the tunnel. The Owner then checks those fingerprints against **Certificates** on the tunnel's page. The last step exists because a CA that a token added survives the token's revocation. A tunnel that never had a setup token created skips the routine.